**Questions and answers: where a Claude Code sign-in problem lives**

*Why does sign-in involve a local port at all?*
`/login`, `claude auth login`, and `claude setup-token` each open a port on `127.0.0.1` for the browser to return the sign-in result. Two messages signal that this port couldn't be opened: `The browser can't return the sign-in to Claude Code automatically` and `Couldn't start the local listener that receives the browser sign-in`.

*What brings the automatic return back?*
Claude Code has to be able to listen on `127.0.0.1`. In a sandbox, confirm that the policy permits listening on local ports and then sign in again. When listening should work yet the notice persists, run `/feedback`, which includes your environment details in the report.

*I signed in successfully. Why am I told to sign in again?*
The warning `Sign in again to take your previous account or API key off the config file.` concerns `~/.claude.json`, which may still hold an account you used before. On Linux or Windows it may also hold an API key that a Console login created. Run `claude auth login` in your shell, or `claude auth login --console` for a Console account.

*Why was my cloud session refused?*
`Claude login not accepted · Run /login, then try again` reports a 401: the server rejected the Claude login sent by this machine, usually an expired or revoked one. When the server supplies a reason, it replaces the first part of that line. Complete `/login` and start the session again.

*My remote session can't publish an artifact. Where do I sign in?*
If the artifact login error says that the remote session authenticates through the machine that launched it, sign in to claude.ai on that machine and then reconnect the session.